# How to compare context-management strategies for a Claude agent

These steps follow the Python method in the Claude Cookbook context engineering notebook (March 20, 2026) for judging compaction (replacing earlier turns with a summary) against tool-result clearing (removing old tool output).

**1. Run a baseline first.** Execute the agent with no context-management configuration. The notebook then interprets that single run against both a 1M-token window and a 200K window.

**2. Record total context on every turn, cached tokens included.** On its own, `usage.input_tokens` excludes cached tokens, so cache hits would appear as false dips.

```python
u = response.usage
total_in = (
    u.input_tokens
    + (getattr(u, "cache_read_input_tokens", None) or 0)
    + (getattr(u, "cache_creation_input_tokens", None) or 0)
)
```

**3. Plot tokens against turns, one line per session.** Mark clearing turns with dashed vertical lines and compaction turns with dash-dot lines.

**4. Draw reference levels.** A trigger is the configured token threshold for a strategy, and each one gets a dotted horizontal line. The notebook's `plot_trajectories` helper accepts them as, for example, `triggers={"clearing": 20000, "compaction": 50000}`. Add a line at 200,000 tokens, the point at which earlier models would hard-stop the run. A run on a 1M-token window can continue above that line.

**5. Check the baseline's shape.** An unmanaged agent's context only grows. The notebook's baseline rose on every turn, logged zero context events, and ended at its peak of 335,279 tokens. Its line therefore had no vertical markers and crossed the 200K reference.

**6. Compare outcomes side by side.** The `plot_summary_bars` helper charts two numbers for each session: the final context size in tokens and the count of `read_file` calls.